**A suggested model that may not accept the request**

Copying a refused Claude API request and swapping in the model name that the refusal suggested isn't guaranteed to work, because the request might not be valid for that model. The suggestion also isn't always there. Only a request that set `fallbacks` gets one, so Python code should read it as optional:

```python
hint = response["stop_details"].get("recommended_model")
```

The field is `recommended_model`, part of the beta refusal `stop_details` on `beta/messages`, and it should be treated as a hint.